**Which command in the PDF Viewer plugin for Claude handles forms with blank fields, and can I see what's being entered as it goes?**

Use `/fill-form`. In the PDF Viewer plugin for Claude, this slash command fills the form fields of a PDF interactively, and it gives live visual feedback while doing so. You can therefore follow the entries visually during filling. Its one-line description is "Fill PDF form fields interactively with live visual feedback". It is one of the plugin's four commands, alongside `/annotate`, `/open` and `/sign`.